`anthropic-beta: ce-plugins-2026-09-01` is a header that the Get Plugin endpoint of the Claude Plugins API (`GET /v1/organizations/plugins/{plugin_id}`) accepts but does not require. Leaving it out has one consequence: the request must then send the `anthropic-version` header, for example `anthropic-version: 2026-10-21`. Only Claude Enterprise organizations have the Plugins API; Claude Platform (Claude Console) organizations and organizations with HIPAA readiness enabled do not.